**A person re-enabled Claude in a channel my script disabled. Who wins?**

*My script uses the Claude Tag API to turn Claude off in a channel. If someone then turns Claude on from claude.ai, does my value get restored automatically?*

No. The outcome depends on Claude Tag read-only mode, the organization setting that limits manual changes in claude.ai and Slack. With the mode off, the person's edit takes effect, and Claude remains on in that channel until your script writes the value again. With the mode on, claude.ai rejects the person's attempt, so the off value from your script is left in place. This applies to Claude Enterprise organizations, the only ones that can use the beta Claude Tag API.